# Troubleshooting: unexpected counts with the advisor tool's `max_uses`

This entry covers the advisor tool (type `advisor_20260301`, beta header `advisor-tool-2026-03-01`) in the Claude Messages API, where an executor model doing the task calls an advisor model for guidance. The optional integer `max_uses` on the tool definition limits those calls and is unlimited by default. Managed Agents has no such option.

## Symptom: `max_uses_exceeded` on the first advisor call of a new request

The tool sets `"max_uses": 2`, and a request gets this block the first time the executor consults the advisor:

```json
{
  "type": "advisor_tool_result",
  "tool_use_id": "srvtoolu_abc123",
  "content": {
    "type": "advisor_tool_result_error",
    "error_code": "max_uses_exceeded"
  }
}
```

**Cause.** The limit is counted per turn, and one turn may cover several HTTP requests. A request belongs to the turn already in progress in two cases: it resumes after `pause_turn`, or its last message holds nothing but `tool_result` blocks. In an agent loop that only returns tool results, two earlier advisor calls have already used up a cap of 2.

**What to do.** The request has not failed, and the executor keeps working without more advice. Raise `max_uses` if the whole turn needs more consultations.

## Symptom: a turn makes more calls than `max_uses`

A turn with `"max_uses": 2` shows more than two successful advisor calls.

**Cause.** Check whether the turn was resumed with a resumption token, which belongs to Resumable Messages (in beta). In that case the cap is applied to each request separately, so the total for the turn can go above the configured number.

**What to do.** Treat `max_uses` as a per-request figure when estimating advisor calls for turns resumed that way.